A smart-home assistant lets Claude call functions that set thermostats and dim lights. Its executor loops over each reply and fires every tool call without looking at why the reply ended.

The assistant has Resumable Messages enabled, a beta feature of the Claude API, and the executor needs a guard for two stop reasons. When a response has no `available` token in `stop_details.resumption` and its `stop_reason` is `refusal`, the client must not run that response's tool calls. The same holds for `schema_enforcement_failed`, a rare case in which the client also discards the response.

In Python, with the response parsed into a dictionary:

```python
if response["stop_reason"] in ("refusal", "schema_enforcement_failed"):
    run_tools = False
if response["stop_reason"] == "schema_enforcement_failed":
    keep_response = False
```

The `run_tools` and `keep_response` flags are the app's own variables, checked before anything touches a device.